**Q: Where do I type a data question for Claude Tag, and where does the answer show up?**

Type it as an ordinary Slack message that mentions `@Claude`, and post it in the channel where your team discusses those metrics. For example:

```text
@Claude show signup growth by week for the last quarter, and explain the two dips people were debating above.
```

Claude then either queries the data warehouse (the database holding your analytics tables, like BigQuery or Snowflake) or reads the channel history. It posts progress in the thread as it works, and the finished result arrives in that same thread. A warehouse question like this one needs the channel to have a data warehouse connection.